When a test request fails under Enterprise Frontier Safeguards (EFS, beta) on Claude Models on Google Cloud (Google managed), the checks split by cause. One set covers the user profile: is it named on the request, is it active, and has a newly made one had the minute or more it can need to reach Google Cloud? Those go with the error `storage_not_approved`. The other set covers storage and enrollment: is the region's bucket active, and was EFS turned on for the project? Those go with `storage_bucket_required`.